Oleg is porting an approval handler from TypeScript to Python. His original code uses a cancellation signal, and he wants to know which of its arguments carry over.

In both languages, the Claude Agent SDK's `canUseTool` callback (`can_use_tool` in Python) receives three arguments. The first, `toolName`, names the tool Claude wants to use, such as `"Bash"`, `"Write"` or `"Edit"`. The second, `input`, holds the parameters Claude is passing to that tool, and its contents vary by tool. The third is `options` in TypeScript and `context`, a `ToolPermissionContext`, in Python.

That third argument includes optional `suggestions`, which are proposed `PermissionUpdate` entries that avoid prompting the user again, and a cancellation signal. The signal is where the languages differ. TypeScript's `signal` is an `AbortSignal`, while the Python signal field is reserved for future use, so Oleg's Python version can't rely on it.